**Q: I cloned anthropics/launch-your-agent and noticed a second skill called `wrap-up`. What does it actually do?**

The `wrap-up` skill, version 0.2.0, closes out a Claude Managed Agent build, or revisits one later. It is a Claude Code skill in the GitHub repository anthropics/launch-your-agent, alongside `/launch-your-agent`, which helps a technical founder build the agent. The wrap-up refreshes the overview page, recaps every primitive the founder now owns (building blocks such as sessions, deployments and memory stores), and shows the run log and live status. It also suggests 1–2 tailored next upgrades and does a hygiene sweep, which covers archiving sessions, keeping the key only in `.env`, and keeping literal dates out of deployment kickoffs.